A support engineer is chasing two odd cases in a streaming chat. In one, a user opens the page while a reply is already being written. In the other, the model call fails partway and leaves half a sentence on screen.

The road trip planner quickstart in anthropics/claude-quickstarts handles both for Claude Managed Agents previews, the speculative fragments streamed before a complete, buffered event arrives.

When the client attaches mid-generation, it receives deltas for a preview that it never saw open. Those deltas are dropped, and the buffered event delivers the whole message.

When a model request errors, its buffered event is never produced, so nothing would arrive to retire the partial snapshot of the reply. The request's terminal `span.model_request_end` event drops the snapshot instead.